After an agency connects single sign-on in Claude for Government, sign-in begins in a Claude app or the web portal. From either starting point, the person is passed on to the agency's identity provider. A tenant administrator who has just made the connection and wants to confirm it functions can do so inside the tenant setup wizard: the Single sign-on step provides **Test sign-in** for this check.